**`GET /v1/organizations/plugins?limit=100`: read everything, each night**

`GET /v1/organizations/plugins?limit=100` returns a page of plugins in the Claude Enterprise Plugins API, and a nightly security job keeps paging until `next_page` is `null`. From the list it reads `reach` (how far the served version extends) and `content_scan` (its scan result) for all plugins, on every run. Narrowing by `updated_at` is unsafe. A change to `content_scan` alone, such as a verdict arriving later, leaves that timestamp as it was. A plugin removed by a Git synchronization or an account deletion raises no event, so only its absence from the complete list shows the removal.